**How an MDM-delivered Claude Desktop profile reaches the app on macOS**

Delivering a Claude Desktop `.mobileconfig` file through MDM is enough to get it into Managed Preferences on a Mac, since it lands there automatically. What the profile is called depends on how the MDM installs it. Installed for one account only, it is a user profile, shown as user level in some MDMs. Installed for the entire computer, which some MDMs call computer level, it is a machine profile.